**Q: I asked Claude to pull up a document we wrote together in an earlier conversation, and it said it can't search my old chats. Is that work lost to it?**

There are two ways around this. One is to turn on the "Search and reference chats" option in your Claude settings so that Claude can search your past conversations. The other is to copy the content and paste it into the current conversation. Claude Academy's "phone a friend" prompt, which finds reviewers for a piece of work, builds in this fallback: when the work came from an earlier chat, Claude is told to search for it, and if it can't, to explain how to enable "Search and reference chats" or to ask for a paste.